Priya, an analyst at an investment firm, is setting up several AI agents to study an emerging industry over weeks. What one agent learns on Monday should change what another looks for on Thursday, and she wonders how they ought to be linked.

For agents that build on accumulated findings over time, Anthropic's April 10, 2026 post on multi-agent coordination patterns advises shared state over a message bus. Shared state means a persistent database, file system or document that every agent reads and writes directly, while a message bus routes individual events to subscribed agents. The post's example is a research synthesis system that gathers knowledge continuously: agents return to the store repeatedly, see what others have discovered, and adjust their investigations. Priya would seed a store with her question and let each agent check it, act on what it finds, and write its results back.